When a law clinic supervisor wants students to learn by reviewing and editing a document instead of writing it from scratch, Claude can be instructed to produce the work product and flag the items that need the student's review. The supervisor selects this by setting `pedagogy_posture` to `assist` in the guide for the practice area. That setting is read by the draft skill of the legal-clinic plugin, which Anthropic publishes in its claude-for-legal GitHub repository.